**Reviewing files that Claude changed through Bash**

When Claude Code in VS Code alters files by running Bash commands under auto or bypass permissions mode, a developer may want to look over those edits afterward. Version 2.1.348, released December 15, 2026, made such files reviewable, provided the project was a Git repository. The place where they started to appear is Review Session Changes.